**Q: Quickest way to see the preserved-thinking 400 seems to be corrupting a few live user conversations. Any objection?**

Yes: use a test key, and never run this against production traffic. The self-test that proves the enforced path of the Claude API's preserved-thinking check builds its own broken conversation in three short requests. It mints a `thinking` block with a one-turn conversation, replays it unchanged as turn two (expect `input_transformations: []`), then replays it with the first user message edited. That last request should return a `thinking_dropped` entry with `reason: "prefix_binding_mismatch"`, or the 400 when run in error mode. The three requests are billed at the model's normal rates.